`GET /v1/compliance/review/cases/{case_id}` returns one Safety Case. The endpoint is part of the Safety Cases API, which is in beta and belongs to Anthropic's Compliance API. A Safety Case is a case that Anthropic sends your organization about flagged messages. Replace `{case_id}` with the Safety Case's `id`, and send the `anthropic-version` header, as on every request to this API.

```http
GET /v1/compliance/review/cases/rvc_01Hq3Zt8KpWv5NcR2yLbXs7D
```